**Onboarding memo: our build-monitoring agent**

Welcome to the team. The service you are inheriting runs on Claude Managed Agents. It starts long builds and answers engineers' questions while those builds run, which depends on async tools: the agent keeps working and responding while its tool calls are in progress. We enable them per session by setting `async_tools` to `{"type": "enabled"}` at creation.

You will see the string `managed-agents-2026-04-01` in our client. It is a beta header. On Claude Platform, beta headers open access to experimental features and new model capabilities before those join the standard API. Async tools are in Beta on the Claude API, on Claude Models on Google Cloud (Anthropic managed), and on Claude Platform on AWS, so our requests need this header wherever we deploy. Please leave it in place.

Our model is Claude Sonnet 5.5. If you want to try another Sonnet or a Haiku model, the ones listed for async tools are Claude Sonnet 5.6, Claude Sonnet 5, and Claude Haiku 5.5. Those three and Claude Sonnet 5.5 are available on all three platforms.

Expect old conversations to remain. A session is a stateful resource, and its transcript stays until someone deletes it. That holds for sessions with async tools too. The feature is not eligible for zero data retention (ZDR), with one exception, self-hosted Managed Agents under Legacy ZDR.

Colleagues occasionally ask about HIPAA. Claude Managed Agents is not eligible for it, and that status extends to every sub-feature, async tools among them.